**Checking page counts and deadlines precisely**

An estimate is not enough to show that a proposal fits its page and format limits; the limits have to be measured. Likewise, a deadline counts as confirmed only when it is confirmed in the solicitation's own time zone. These two requirements belong to the checklist that runs ahead of any submission under grant-rfp-writer, one of the skills in the Small Business plugin from Anthropic.